**Adding code execution to a request (Python)**

The code execution tool, which lets Claude run the Python it writes in a container on Anthropic's side, takes one entry in the `tools` list of a Messages API request. The entry has a `type` and a `name`. In Python, the list can be kept in a constant:

```python
TOOLS = [{"type": "code_execution_20260120", "name": "code_execution"}]
```

The request then passes that constant as `tools=TOOLS`. The date that ends the `type` value is the tool's version, and the current versions are listed in the Tool reference.